**Why a resumed Claude Code session can miss a job's outcome**

Suppose a person starts a long build through a remote Model Context Protocol (MCP) server, exits Claude Code, and resumes the session afterward. Whether Claude sees the build output depends on one thing: the server must still know the job. If the server has already discarded it, the result is gone. For that reason, servers that answer tool calls with MCP tasks, the handles that Claude Code polls with `tasks/get`, should keep each finished result for at least an hour. Longer retention is better where the server can manage it.